In Claude Managed Agents, a vault authenticates a CLI through a short registration step. The developer registers an API key together with an environment variable name and the domains the key can reach. CLIs installed in the agent's sandbox can then use it to make authenticated API calls.